**Architecture decision record: no message thread for the video-rendering assistant**

*Status:* accepted.

*Situation.* Two of our Claude agents use async tools on the Messages API, meaning a tool call can finish later and its output is then sent as a late result. We evaluated message threads (beta, header `message-threads-2026-08-12`), which let the API hold the conversation so that each follow-up request, called a continue request, carries only new messages.

*Forces.* Threads are short-lived, expiring 5 minutes after their last request. An async call that runs for minutes can therefore end after its thread is gone. The request delivering the late result then gets a 404, and we have to replay, which means sending the whole conversation from our own copy in a new create request. An occasional replay is tolerable. When most late results would end that way, the conversation should be sent without `thread`.

*Decision.*

- The rendering assistant omits `thread`. Its jobs typically take around twelve minutes with no requests in between, so most of its late results would find the thread expired.
- The catalog-lookup agent keeps `thread`. Its calls usually finish well within the thread's lifetime.

*Consequences.* Short call times don't make the catalog agent safe from the 404. Some threads reject late results altogether, and nothing announces this in advance; we learn of it only when a continue request returns the 404 with code `thread_not_found`. The catalog agent thus retains its replay path. We will count how many of its late results trigger the error, and if that becomes the majority, it will also send its conversations without `thread`.